**Letting plugins make their requests while the allowlist stays at None**

An Owner of a Claude Team or Enterprise organization may want cloud code to make the web requests listed by a member's plugins, such as Claude Science plugins, without changing the allowlist. That works if two toggles are on together: **Allow plugin-listed web requests** and **Allow network egress**. With both enabled, the listed requests are possible although **Domain allowlist** is **None**. All three controls are in **Organization settings > Capabilities**.